**An exported API key can end up in your server**

Leave an API key, auth token, or base URL exported in your shell, run Docker Compose, and your self-hosted Claude Managed Agents server receives those values and makes model calls with them. Prevent that first:

```bash
unset ANTHROPIC_BASE_URL ANTHROPIC_API_KEY ANTHROPIC_AUTH_TOKEN
```

Customized stacks need up to two exports in that shell. One names every Compose file when there are extras, with `docker-compose.yml` and any `docker-compose.override.yml` among them: `COMPOSE_FILE`. The other supplies a custom project name: `COMPOSE_PROJECT_NAME`.